The Wyndham Hotels and Resorts plugin for Claude lets users compare hotel amenities and prices. The comparison covers the portfolio of Wyndham Hotels & Resorts, which the plugin's marketplace listing describes as running from affordable hotels and airport stays to beach resorts, extended-stay options, pet-friendly rooms and business accommodations.